The test suite of the anthropic-sdk-go repository mostly depends on a mock server set up against the OpenAPI spec. CONTRIBUTING.md for the Anthropic SDK for Go says that most tests require one, and it links to steady (github.com/dgellow/steady) for the purpose. The first script below sets up the mock server, and the second runs the tests:

```sh
$ ./scripts/mock
```

```sh
$ ./scripts/test
```